**Q: I'm writing a verifier for Claude Tag's Federated agent access. What exactly is the token I'll receive?**

It is a JSON Web Token (JWT) signed by Anthropic and valid for 10 minutes. Its subject names your organization and the agent in this form:

```
wimse://identity.anthropic.com/org/<your organization ID>/agent/<agent ID>
```

The audience names the destination that the token was issued for, which is your gateway, your authorization server, your Google Cloud provider, or AWS. Your verifier checks the signature against the public keys that Anthropic publishes, along with the issuer, audience, expiry, and subject. The subject check is required for every connection type, since it is what ties the token to your organization.